After a signing key changed, a ticketing platform's script began rejecting signed summaries of Anthropic's access records that it had archived months ago. The script judged old files by today's key list.

The Access Transparency transparency log (beta, Compliance API) calls these summaries checkpoints and treats two cases differently.

A checkpoint you saved earlier needs only one valid signature from a key that was signing when you saved it.

A newly fetched checkpoint needs a valid signature from every required key, as determined from the Published key fingerprints table for the fetch date. For each such key:

1. Find the signature line named for your origin (`axt.anthropic.com/<your organization UUID>`) whose first 4 decoded bytes equal the key's `key_hash`.
2. Verify the remaining bytes with that key's `public_key`.

The script should record when each checkpoint was saved and apply the matching rule.